Branches that inspect why generation ended need one addition when Text Completions code moves to `client.messages.create()` in the `anthropic` Python SDK 1.x. Comparisons against `"max_tokens"` and `"stop_sequence"` remain valid, since both `stop_reason` values exist on the Messages side too. The case to add is the one for a response that completes normally, which Messages reports as `"end_turn"`.

```python
if message.stop_reason == "max_tokens":
    ...
elif message.stop_reason == "stop_sequence":
    ...
elif message.stop_reason == "end_turn":  # normal completion
    ...
```